Two developers at a logistics firm notice the same thing: a Model Context Protocol (MCP) feature is still written up in the specification, yet it is marked as on its way out. Ana is starting a new server, and Tom maintains one that already uses the feature.

SEP-2596, the MCP lifecycle policy created on 2026-04-17, calls this state Deprecated. A Deprecated feature remains in the specification but is scheduled for removal, and a migration path is documented for it.

The policy gives each developer a different expectation. New implementations SHOULD NOT adopt the feature, so Ana should build without it. Existing implementations SHOULD migrate before the earliest removal date, so Tom should read the documented migration path and finish the change ahead of that point. SEP-2596 is kept as a historical record, and both should take authoritative requirements from the current MCP specification and its changelog.